**Q: If every approver has already been escalated to, I assume the stakeholder-summary skill in claude-for-legal's commercial-legal plugin just leaves out the escalation status line. Correct?**

A: No, the line stays. When all the approvers that the contract review named have been routed, the skill keeps the reconciliation block in a one-line form, where N is the number of named approvers:

```markdown
**Escalation status:** [N] of [N] escalation targets routed.
```

The block is omitted in a different case, which is when the upstream review surfaced no escalations at all. A review that named three approvers, all of them routed, therefore produces a line reading "3 of 3 escalation targets routed", while a review that named nobody produces no block.